**Reference card: `values.yaml` keys for the MCP tunnel Helm chart with programmatic access**

Programmatic access means that the chart's setup component authenticates to the Tunnels API through a Workload Identity Federation rule. The keys below apply to that mode of Anthropic's MCP tunnel chart for Kubernetes. MCP tunnels on Claude Platform are in research preview.

| Key | Value | When to set it |
| --- | --- | --- |
| `api.wif.federationRuleId` | Rule ID, `fdrl_...` | Every programmatic install |
| `api.wif.organizationId` | Your organization ID | Every programmatic install |
| `api.wif.workspaceId` | Workspace ID, `wrkspc_...` | The tunnel is in a non-default workspace |
| `tunnel.id` | `""` or `tnl_...` | Set an ID to attach to an existing tunnel |
| `tunnel.tokenVersion` | A string such as `"1"` | Increment it to rotate the token |
| `gateway.config.routes` | Name and URL pairs | One entry per upstream MCP server |
| `gateway.config.upstream.allowed_ips` | Used for upstream IP validation | See the last note |

**Notes**

- Setting `workspaceId` is only half of the non-default workspace setup. The rule's service account must also be a member of that workspace, since the Tunnels API authorizes against those memberships.
- An empty `tunnel.id` tells the setup hook to create a tunnel during install. A `tnl_...` value points the deployment at a tunnel already created in the Claude Console.
- Changing `tokenVersion` from `"1"` to `"2"` rotates the tunnel token on the next upgrade.
- Certain managed Kubernetes distributions place the Service CIDR outside the standard private ranges. On such a cluster, add `allowed_ips` if your routes target in-cluster Services.